The `Citations` property of a `DocumentBlockParam` controls citations for that one document in the Claude API C# SDK. Citations are entries in the response that identify the cited text and its location in the supplied material. Setting the property to `new CitationsConfigParam { Enabled = true }` switches them on, and the setting is made per document, on the block itself.

```csharp
new DocumentBlockParam
{
    Source = new PlainTextSource("Returns are accepted within 30 days."),
    Title = "Return Policy",
    Citations = new CitationsConfigParam { Enabled = true },
}
```